An on-call engineer is woken by a warning about suspicious behavior in a cloud app. She needs to see that warning in full, check what else happened, and understand the detection rules and exceptions in force. Her company uses Reco and has added its connector from the Claude marketplace.

Reco's MCP server gives Claude tools, which are named operations against the Reco tenant. Six of them concern threats and events:

```
list_events
list_threat_alerts
get_threat_alert
list_threat_detection_policies
list_exclusions
list_audit_logs
```

Five begin with `list_`, and `get_threat_alert` is the only `get_` tool among those named in the Reco listing. The names follow her questions: alerts for the warning, events and audit logs for activity, and detection policies and exclusions for rules and exceptions. She does not have to memorize them, because Reco's server lets her query this live data in plain language, within what her credential is authorized to see.